A fantasy-football site writes a joking recap for each of its leagues every week. The job that launches the recaps rebuilds the same model choice, commentator voice and tool list for every league, and a second job for playoff weeks has drifted out of step with the first.

In Claude Managed Agents, a beta feature using the header `managed-agents-2026-04-01`, that setup belongs in one resource called an agent. It bundles the model, system prompt, tools, MCP servers and skills that shape how Claude behaves during a session. The developer creates it once, for instance with `client.beta.agents.create` in the Python SDK, and keeps the returned ID, which looks like `agent_01HqR2k7vXbZ9mNpL3wYcT8f`. Both jobs then reference that ID each time they start a session for a league. Agents are versioned, so the one commentator persona is easier to manage across many sessions than scattered copies are.